**Q: Odd results after I pinned every server-side fallback entry to `speed: "fast"`. One config gives a 400 for the entire call, and another just hands me the refusal. Shouldn't the Claude API slow down instead?**

A: Not with that setting. In server-side fallback, `"fast"` on an entry means fast only, so the attempt never drops to standard speed. Your two results match its two failure cases:

- When the entry's model has no fast mode, the whole request returns a 400 error.
- When your fast mode limit on that model is 0 or has been reached, you get the previous refusal back.

For the slowdown you expected, remove `speed` from the entry. The attempt then runs fast where fast mode is available and has room, and at standard speed otherwise.